A mid-level lawyer in a hospital group's legal department can approve only smaller settlements, and he wants Claude to know whose desk the bigger calls land on. The plain-English escalation question handles this. It sits in Pillar 1 (Risk calibration) of the `/cold-start-interview` setup skill in the litigation-legal plugin, from the GitHub repository anthropics/claude-for-legal, and takes about a minute. The skill tells Claude to ask it directly:

> When a matter needs something above your authority — a settlement offer above your band, a demand you can't answer alone, a hold decision that needs the GC — who does that go to? Give me a name, a role, or "I decide myself."

He can reply with a person's name or with a role such as the GC (general counsel). "I decide myself" is also an accepted answer.